A removals company's dispatcher streams replies from Claude Sonnet 5.6 and books a van for every tool call found in the finished message. One booking arrived with a date and no address.

The presence of a `tool_use` block, Claude's request to call a tool, does not make it safe to execute. A stream helper's final message in the Claude SDKs can end with a `tool_use` block whose input is incomplete. Tools should run only when `stop_reason` is `tool_use`, and on a stream only after the `message_stop` event. Calls inside a `schema_enforcement_failed` response, which Claude Sonnet 5.6 and Claude Opus 5.6 return when output never matches the schema, must not run.

The dispatcher now waits for both signals before booking. It also avoids assuming that every requested move was covered, since a successful response can hold fewer tool calls than Claude made.